An operations engineer attached an automatic command check to his deployment skill in Claude Code. Two things puzzle him: at the start of a session the check never fires, and after he clears the conversation it goes quiet again.

Both follow from the lifetime of skill hooks, which are hooks defined in a skill's YAML frontmatter. They don't run before the skill has been invoked, whether by him or by Claude. They are removed when he exits, or when he leaves the conversation with a command such as `/clear` or `/resume`.

To get the check, he or Claude invokes the deployment skill first, and does so again after `/clear`. When a hook should go away earlier than the end of the conversation, the `once` field is the way to remove it sooner.